**Q: Which citation style should I use for the literature in a protocol built on the anthropics/healthcare template?**

The preferred format is that of the International Committee of Medical Journal Editors (ICMJE). Section 11, References, of the clinical trial protocol template in Anthropic's anthropics/healthcare repository asks for a list of relevant literature and citations for all publications referenced in the text of the protocol. It calls for a consistent, standard, modern format, and it notes that the choice might depend on the format required by the journal where you anticipate publishing, giving N Engl J Med and JAMA as examples. Sample citations are provided for a journal article, a whole book, a book chapter, a web site and an electronic mail message.